Administrative work in a Claude Enterprise organization can be divided among members with the "Custom" role in eight ways, and the available levels differ. Four areas can be granted either read-only (View) or with write access (Manage): Identity & Access, Billing, Privacy, and Libraries. One has no Manage level at all: Analytics. Three have no View level and come only as Manage: User Management, Directory management, and Claude Design Admin. Together these are the admin permission areas of a custom role.